### My table of retryable statuses didn't predict a retry

**Question.** I've run Go API clients for years and wrote a runbook mapping HTTP statuses to "retried" or "not retried" for the Anthropic Go SDK. A colleague says the table can be wrong. How?

**Answer.** A response header can override it. For most methods, such as `client.Messages.New()`, the SDK checks for `x-should-retry`, and if it is present with `true` or `false`, that value decides in place of the status. A normally retryable status such as 409 or a 5xx is not retried under `false`, and `true` asks for a retry whatever the status.

Note the exception in your runbook. Some create methods, such as `client.Beta.Agents.New()`, retry only on a 429 or a failure to connect, and they return any other error without a retry even with `x-should-retry: true`.